**Pulling in plugin changes by hand in Claude Code**

When a marketplace's background auto-update (the unattended refresh after a session starts) is off, Claude Code users fetch the owner's changes themselves. Neither a manual update nor an automatic one replaces a plugin unless the plugin's computed version has changed, so an unchanged version means the user keeps the copy they have. The shell form of the manual update is `claude plugin update <plugin>@<name>`, and the in-session form is `/plugin marketplace update <name>`, with the marketplace's name in place of `<name>`.